A school district's IT coordinator asks a planning chatbot how long it will take to rewrite the help guides for new classroom tablets. The chatbot, built on Claude Opus 5.6, gives a very short estimate, and its plan for handing out the tablets has no schedule.

The developer can explain both results. The Claude API tells Claude Opus 5.6 its approximate writing speed in a short system prompt note, and the model uses that speed for rough time estimates. For a task it is given, the estimate usually assumes that the model does the work. Its plans might also omit timelines and waiting periods, such as those in a rollout.

The fix is in the prompt: ask for a timeline and say who does the work.

```text
Two staff members will write these guides. Give a week-by-week timeline, including waiting periods.
```